A number that Claude computed, assumed or drew from an earlier conversation with a prospective client has to be flagged wherever it appears, because it was not read straight off a file. The requirement covers the two prospect-facing documents, the Prospect Summary and the What-to-Expect memo, just as it covers the Analyst Handoff written for the firm's analysts. The prospect-intake skill in Anthropic's Claude for Financial Advisors plugin calls this marking Inferred vs. Read.